The canonical client tool loop of the Claude API is a `while` loop keyed on `stop_reason`.

1. Send a request with the `tools` array and the user message.
2. Claude responds with `stop_reason: "tool_use"` and one or more `tool_use` blocks.
3. Run each tool and format the outputs as `tool_result` blocks.
4. Send a new request containing the original messages, the assistant's response, and a user message with the `tool_result` blocks.
5. Repeat from step 2 while `stop_reason == "tool_use"`.